**Which NuGet registry works with the MCP Registry**

`https://api.nuget.org/v3/index.json`, the official NuGet registry, is the one NuGet source that the MCP Registry supports for now, so a Model Context Protocol (MCP) server hosted on a different NuGet registry falls outside current support. The MCP Registry is in preview and may change before general availability. A NuGet package such as `Username.AzureDevOpsMcp` is declared in the `packages` array of `server.json` with the type value `nuget`:

```json
"registryType": "nuget",
"identifier": "Username.AzureDevOpsMcp"
```